`capabilities.code_execution.supported` is a value that the Models API returns for a Claude model. Reading it before sending a request shows whether that model supports programmatic tool calling, the feature in which Claude calls your tools from code in a code execution container. The check is useful because Claude Haiku 4.5 accepts the required `code_execution_20260120` tool version without supporting the feature.